**Tenant admin here, Claude for Government. How do I see what a specific organization's owners see?**

There are two routes from the tenant admin portal into an organization's admin view, which is where that organization's users, seats, and settings are managed. The first is the **Organizations** page, from which a tenant administrator can open the admin view of any organization in the tenant. The second is the **Switch to org view** link, which sits at the bottom of every tenant admin page. The link is convenient when you are partway through other agency-wide work, because you don't have to go back to the **Organizations** page to find it.